**Question: Where did the summary go after I switched to titles?**

I set `display: "titles"` on Claude Opus 5.6 expecting a heading above each summarized thought. The short titles arrive, but the summary text doesn't. Did I break something?

**Answer:** Nothing is broken. Thinking titles take the place of the thinking summary, so the two don't come together. With `display: "titles"`, Claude Opus 5.6 can stream short titles that say what it's working on, and your interface can present them as a progress indicator. If your design needs the summary text, use `display: "summarized"` instead, bearing in mind that Claude Opus 5.6 returns each summary after the reasoning ends. Thinking titles are in beta on Claude 4 and later models.